"System prompt" and "system card" sound alike, yet for Claude Opus 5 they name separate documents. The system prompt is what Claude Opus 5 uses on claude.ai and the Claude apps, and it is published at https://platform.claude.com/docs/en/release-notes/system-prompts/overview#claude-opus-5. The system card deals with the model's safety evaluations and deployment decisions, and its home is https://www.anthropic.com/claude-opus-5-system-card. Each has its own subject and its own address.